**`autoCompactWindow` in a Claude Agent SDK `AgentDefinition`**

`autoCompactWindow` is an optional number that lowers the auto-compact window for one agent. It applies when that agent runs as a subagent, a separate instance spawned by the main agent. The value is a token count and must be `100000` or more. The field needs TypeScript Agent SDK v0.3.296 or later, and it does not exist on the Python SDK's `AgentDefinition`.

```typescript
"research-assistant": {
  description: "Explores files and summarizes findings.",
  prompt: "You are a research assistant.",
  autoCompactWindow: 100000
}
```